**Rules for `allowed_hosts`**

`allowed_hosts` is a required field on every secrets file entry of Claude Code's self-hosted Agent Proxy. It decides where the entry's secret may go, and the hosts on the claude.ai credential don't. Each item takes one of two forms: an exact host with at least one dot, or `*.` followed by a domain of at least two labels that you control. A bare `*` is refused, as are wildcards over some shared domains. Don't use a wildcard over a domain where anyone can register a name.